An escape-room booking platform generates a separate JSON schema for each venue's puzzle feedback form, hundreds in all. One afternoon requests begin failing with status 429, including the plain booking-summary call that has worked for months.

The response is a `rate_limit_error` carrying the error code `schema_compilation_rate_limit_exceeded`. With structured outputs, the Claude API compiles a JSON output schema before Claude runs, and each organization has a share of compile time. This code says the share is used up, for example from sending many different schemas. Once that happens, a schema compiled earlier can get the error too, which explains the booking summaries.

There are two responses: retry later, or send fewer different schemas, such as one shared feedback schema for all venues. On Amazon Bedrock and Claude Models on Google Cloud (Google managed), this same case returns a 529 error instead.